**Focusing on failures without biasing the split**

Failures are the natural thing to study when improving a Claude app against an eval, and nothing prevents the analyzer that proposes changes from dwelling on the failing cases it has been given. What must not happen is choosing those cases by their baseline score. When a handful to a couple dozen failures are needed for a pattern to emerge, enlarge the readable slice until it contains them. That slice is train, and membership in it comes from a random draw stratified by `tags[0]`.